When direct sources produce no answer to a support question, reasoning from comparable cases is still possible. Claude can look at how similar questions were handled earlier, at what worked for comparable accounts, and at general best practices such as industry standards and norms. This fallback is reserved for that situation and is called inferred or analogical evidence. It forms Tier 5 in the customer-research skill of Anthropic's customer-support plugin.